An empty result during the first seconds of a Claude Enterprise MCP tunnel connection check calls only for a repeat of the log search. Continued absence of `relay authenticated` from the tunnel client's log is a different matter, and its troubleshooting case is named "The tunnel client never connects". A third outcome is that those lines appear without a route name you expected, and the fix there is adding that route.